A user might tell the interviewer that breach notification happens within 72 hours while the company's own data processing agreement (DPA) template says "without undue delay". Claude is meant to catch such a gap and ask which of the two is the real position. Finding these mismatches comes from comparing each template term with the interview answers, a step set out in the `cold-start-interview` skill of the privacy-legal plugin in Anthropic's claude-for-legal repository.